**What a "Commit" is in TRES Finance**

In TRES Finance, the word "Commit" refers to on-chain data collection. A user who wants to sync wallets, pull balances or collect data can have one triggered from Claude Code, provided that the wallets in question have already been onboarded. The TRES Finance Plugin includes a skill for this purpose, named `tres-data-collection-commit`.